`hosting/modal/modal_app.py` deploys the Python Claude Agent SDK container to Modal in the Claude Cookbook recipe "Hosting your agent". It looks up or creates the app, builds the image from the shared Dockerfile, generates a bearer token, creates a sandbox and prints the URL for port 8000. Here `sessions_volume` is the `modal.Volume` for sessions. The `"serve"` argument is appended to the image's ENTRYPOINT, like Docker Compose's `command:`.

```python
app = modal.App.lookup("research-agent-hosting", create_if_missing=True)
image = modal.Image.from_dockerfile("hosting/Dockerfile", context_dir=".")
auth_token = secrets.token_urlsafe(32)
sandbox = modal.Sandbox.create(
    "serve",
    app=app,
    image=image,
    secrets=[
        modal.Secret.from_name("anthropic"),
        modal.Secret.from_dict({"AGENT_AUTH_TOKEN": auth_token}),
    ],
    volumes={"/data": sessions_volume},
    encrypted_ports=[8000],
)
print(sandbox.tunnels()[8000].url)
```